Async tools fit custom tools whose work lasts minutes. Typical cases on the Claude Messages API are a test run, a build or a job on another system, where the application answers the call immediately and sends the result later. The feature is a poor match for a tool that returns in seconds: a deferred result usually costs one more request and a response, so an ordinary result is simpler. Async tools are stable on select models, Claude Mythos 5.1 among them.